**`thinking_mismatch_allowed` compared with `thinking_dropped`**

`thinking_mismatch_allowed` is an `input_transformations` entry type in the Claude API (beta header `thinking-binding-controls-2026-08-01`). Paired with reason `prefix_binding_mismatch`, it says that what came before the thinking block isn't what the block recorded, yet Claude read the block unchanged and it's billed. It appears only where `thinking.block_binding.prefix_mismatch_behavior` is unset, and only on some models. `thinking_dropped` with the same reason describes the same mismatch, but the block was dropped. Both are yours to fix.